**A four-part routine for a live Claude application**

A team that wants its Claude application to stay accurate after release needs checks at several points. Every pull request gets a small set of eval cases, and the pull request can't merge until those cases pass. The complete set of cases is sent together as a single batch. Each night, a portion of the real requests the app handled is graded. These four practices make up the method taught in Claude Academy's lesson on evals in production, titled "Evals in production: CI, batch, and drift."